Client View is the full-page integration option of the Zoom Meeting SDK for Web, built on the `ZoomMtg` object. The `zoom-meeting-sdk-web` skill in the Zoom plugin for Claude recommends it in three situations: the developer wants the familiar Zoom meeting interface, quick integration has priority over customization, and a full-page meeting experience is acceptable. The skill's comparison table describes it as best for "Quick integration, standard Zoom UI".